**We already have a dozen custom roles. When Anthropic turns on connector permissions for our Claude Enterprise org, will people suddenly get locked out, or get access to everything?**

Neither happens. At enablement, each custom role that already exists is seeded with the "All connectors" grant set to "Always allow." That is the most permissive grant available, so the roles impose no added limit, and your organization-wide tool policy alone determines each member's effective ceiling at that moment. Nobody gains access and nobody loses it.

Treat that state as your baseline. Role grants can narrow within the organization-wide tool policy but can't widen past it, so your first pass through each role's Connectors tab will be about tightening from "Always allow" where you want less access.